**Q: I assumed the geo setting on an Anthropic external key offers a list of locations and that I can switch it whenever I like. Correct?**

No on both points. In the Anthropic Terraform provider, the optional `geo` argument of `anthropic_external_key` (the resource for an organization's CMEK external key config) sets the data residency geo, and `"us"` is the only supported value.

Timing is restricted as well. `geo` can be changed only while no workspace, active or archived, has the key as its `external_key_id`. Once one does, Terraform's plan still shows an update, but the API refuses the change and the apply fails. A clean plan is therefore no sign that the change will go through.